**Q: Scraping the JSON out of a hillclimb `report.html` with my own script. How do I treat values starting with `\u0001S:`?**

Treat them as lookups. A value shaped like `"\u0001S:<key>"` refers to an entry in the embed's `strtab` map, typed `{ [key]: string }`, which stores a single copy of each string of 1 KB or more that repeats across transcripts. In the report itself, `hc-adapt.js` resolves these references at load.

A script that reads the embedded data directly bypasses that step, so it has to take the `<key>` part and fetch the string from `strtab` itself. The map belongs to the `report.html` embed only, and `state.json` never contains it.